Guidance pasted from a word processor keeps getting rejected with `400` in a translation bureau's tool for configuring Claude in Slack, though it looks normal on screen.

Update Bundle, in the beta Claude Tag API for Claude Enterprise organizations only, validates a Bundle's `instructions`. It returns `400` when the text:

- Is longer than 10,000 bytes of UTF-8, counted in bytes and not characters
- Isn't empty but has no visible character, such as only white space
- Holds hidden characters, such as control characters, directional formatting characters, or runs of invisible characters

The bureau's tool should measure the encoded byte length and look for hidden characters before sending. Tabs, line feeds, and carriage returns don't count as hidden, so they can stay. One exception applies: when the text is identical to the stored instructions, the API skips the visible and hidden character checks.